The taskpane of the Claude add-ins for Excel, PowerPoint, Word and Outlook loads from `https://pivot.claude.ai` and makes its calls from the browser, which silently discards cross-origin responses that lack CORS headers. A gateway that an organization places in front of Microsoft Foundry or Google Cloud Vertex AI therefore needs to satisfy the add-in's CORS requirements, and its domain needs to be allowed on the organization's network. Its address must be an HTTPS URL. These three conditions hold for the gateway named in `azure_base_url` on the Foundry path and in `gcp_base_url` on the Vertex AI path.